**Emitting `notifications/claude/channel/permission`**

`notifications/claude/channel/permission` is the verdict a channel server sends to Claude Code to answer a relayed tool approval prompt. In this TypeScript, `mcp` is the MCP server and `m` is the match of a reply like `yes abcde`, with `m[1]` the verdict word and `m[2]` the request ID:

```ts
await mcp.notification({
  method: 'notifications/claude/channel/permission',
  params: {
    request_id: m[2].toLowerCase(),
    behavior: m[1].toLowerCase().startsWith('y') ? 'allow' : 'deny',
  },
})
return
```

The `return` keeps the verdict text from also reaching Claude as chat. Channels are in research preview; Team and Enterprise organizations must explicitly enable them.